The write-spec skill of Anthropic's product-management plugin uses the standard user story format: "As a [user type], I want [capability] so that [benefit]". Stories are grouped by persona and ordered by priority, most important first. The user type should be specific, such as "enterprise admin" rather than just "user". The capability says what the person wants to accomplish, not how, and the benefit explains the value delivered. Edge cases belong in the set, including error states, empty states and boundary conditions, as do different user types if the feature serves multiple personas.